Teams that already route tickets with a traditional ML automation should give their Claude wrapper the same function signature that automation uses. Without such an automation, deployment begins by defining a signature that accepts the ticket's text as a string, wraps the Claude API call, and hands back the summary of the request along with its intent label. Anthropic's ticket routing example names that function `classify_support_request()` in Python, with the parameter `ticket_contents`. The TypeScript, Go, Java and PHP versions call it `classifySupportRequest()`, and C# uses `ClassifySupportRequest()`.